Before a game studio points Claude at eight level-script folders, its tools programmer wants to know how many agent jobs to expect. With Anthropic's orchestration mode example for the Claude API (Python SDK, `claude-opus-5-6`), eight accepted subtasks in one Workflow call mean sixteen prompts: eight investigations and eight verifications.

```python
with concurrent.futures.ThreadPoolExecutor(max_workers=MAX_CONCURRENT) as pool:
    results = list(pool.map(run_one, subtasks))
    verify_prompts = [
        verify_prompt_for(task, result) for task, result in zip(subtasks, results)
    ]
    verdicts = list(pool.map(run_one, verify_prompts))
```

`run_one` dispatches one subagent, and `verify_prompt_for` writes the checking prompt for one result. Both waves share a single pool, where `MAX_CONCURRENT` is 10. Verification waits until the first wave has delivered every result. This fan-out multiplies token usage, so keep it for work that justifies the cost. The PHP port runs sequentially and ignores `MAX_CONCURRENT`.